**What You Set and What You Only Read on `anthropic_beta_rbac_group`**

The `anthropic_beta_rbac_group` resource of the Anthropic Terraform provider (public beta) manages an RBAC (role-based access control) Group. Its schema has two arguments that a configuration can set and five attributes that are read-only.

| Field | Kind | Type | Meaning |
|---|---|---|---|
| `name` | Required | String | The name of the RBAC Group |
| `deletion_protection` | Optional | Boolean | Whether Terraform refuses to destroy or replace the group |
| `id` | Read-only | String | The ID of the RBAC Group |
| `created_at` | Read-only | String | The RFC 3339 timestamp of creation |
| `updated_at` | Read-only | String | The RFC 3339 timestamp of the last update |
| `role_ids` | Read-only | List of String | The RBAC Role IDs attached to the group |
| `source_type` | Read-only | String | How the group was created |

Each settable argument carries a condition. Every configuration must supply `name`, the only required argument, and the name's uniqueness is not enforced. The other argument, `deletion_protection`, is `true` unless set otherwise, and it blocks both destruction and replacement because either one deletes the group. Removing or replacing a group means setting the argument to `false` and applying that change first.

Among the read-only fields, `role_ids` marks a limit on what the resource can do. Terraform can show which roles a group holds but cannot attach them through this resource, because role attachment is managed in the admin settings and is read-only on this API.